A freelance developer wants a client's server to be told whenever something happens in Zoom. The client already runs a server reachable from the internet, and a short delay does no harm.

Webhooks suit this, by the comparison in the `zoom-general` skill of the partner-built Zoom plugin for Claude. With webhooks, Zoom delivers event notifications by HTTP POST to the developer's endpoint. The skill lists two costs against `zoom-websockets`, the other way to receive events: latency is higher, and a public endpoint is required. In return the setup is simpler, and the skill rates webhooks best for most use cases. The freelancer has the public endpoint and no need for the lowest latency, so the plugin's `zoom-webhooks` skill is the one to follow.